Interviewing witnesses and delivering Upjohn warnings both fall outside what Anthropic's employment-legal plugin does during an internal investigation. Its part is record keeping: notes from interviews go into the investigation log, and whether the warnings were given is tracked. That division is stated by the plugin's internal-investigation skill, published in the claude-for-legal repository on GitHub.